To seed its test environments, a QA tooling company generates huge files of fake customer orders in batch requests on Claude Opus 4.7. Each request sets `max_tokens` to 250,000 and sends the `output-300k-2026-03-24` beta header. Rerun on Claude Opus 5.6, those requests return errors.

The header enables extended batch output, which raises the cap to 300,000 on Claude Opus 5.5, 5, 4.8, 4.7 and 4.6, and on Claude Sonnet 5.5 and 5. Claude Opus 5.6 doesn't offer it. A batch request to Claude Opus 5.6 with `max_tokens` (`maxTokens` in Java and PHP, `MaxTokens` in C# and Go) above 128,000 returns an error whether or not the header is present.

The company has two options. It can request 128,000 tokens or fewer on Claude Opus 5.6. A workload that needs longer output in a single turn should stay on its current model, Claude Opus 4.7.